**Does a proxy's per-user limit hold behind the Claude apps gateway?**

*As I remember it, the Claude apps gateway fails over on every 429, so a developer who hits our proxy's budget just rolls on to the next upstream. Still true?*

That was the behavior before v2.1.267 on the gateway server. From v2.1.267, when a proxy upstream with `forward_user_identity: true` answers `429` to a request that carried the developer's email, the gateway returns that response as-is and doesn't try the next upstream. Your proxy's per-user budget or rate limit holds.

One exception remains: if the developer's identity provider token has no email, the request goes out without the email headers, so a `429` to it counts as upstream capacity and fails over. The proxy's other responses follow the gateway's ordinary failover rules.